A fraud review that took 30 minutes takes 90 seconds, a 20x reduction, and output rises by 70x. Anthropic's guide "Building effective AI agents" reports both numbers as results seen in client examples within financial services. They come from automated fraud detection and risk assessment performed by AI Risk Agents, which Inscribe builds and Claude powers.